# Runbook: one shell function for uploaded and generated chat files

Use this Bash function with the Compliance API, available to Claude Enterprise organizations, and a Compliance Access Key holding the `read:compliance_user_data` scope.

```bash
fetch_chat_file() {
  local kind="$1" id="$2" out="$3"   # kind: files or generated-files
  curl --fail-with-body -sS \
    "https://api.anthropic.com/v1/compliance/apps/chats/${kind}/${id}/content" \
    -H "x-api-key: $ANTHROPIC_COMPLIANCE_ACCESS_KEY" \
    -H "anthropic-version: 2026-10-21" \
    --output "$out"
}

fetch_chat_file files claude_file_01UaT9wBcDfGhJkLmNpQrSv7 mockup.pdf
fetch_chat_file generated-files claude_file_01Qm7RzKdTgWnYbVx3HcLpE5 tracker.xlsx
```

**Step 1: pick `kind` from where the ID was found.** An ID in a message's `files` array, or a `project_file` attachment's ID, goes to Download file content. Every ID in `generated_files` goes to Download a Claude-generated file, whose path has `generated-files` in place of `files`. The second call shows why the prefix is no guide: that ID begins with `claude_file_` but was listed in `generated_files`. For metadata alone, the matching endpoints are Get file metadata and Get generated-file metadata.

**Step 2: route other IDs elsewhere.** A `version_id` from `artifacts` belongs to Download artifact content or Get artifact metadata. A `project_doc` attachment's ID belongs to Get project document content, which gives plain text, or Get project document metadata.

**Step 3: supply `out` yourself.** Adding `-J` (`--remote-header-name`) will not name the file, because curl does not read the `filename*` form in which the file content endpoint sends the name. To automate naming, take the `filename` field from the chat messages or Get file metadata response, or decode `filename*`.

**Step 4: clean any name that you did not choose.** Strip everything but the base name, allow only filesystem-safe characters, and refuse names starting with `-` or `.`.